**Interactive pages from MCP servers**

Interactive pages from MCP servers gained abilities in Claude Desktop v19.28495.1 (2026-12-15), for third-party (3P) deployments. A page can load from websites that only its server's resource list names. In Code, a page can send Claude a message each time the person presses Allow once. Also in Code, it can use tools of its own local server that the person switched off for Claude. Tools that the organization blocks stay blocked.